Kenji co-leads a Model Context Protocol (MCP) Working Group and wants to move next week's call, reorder which proposals the group discusses first, and close a stale SEP that falls within the group's remit. He had planned to poll everyone on all three.

The example authority table in SEP-2149 (a Final process proposal created 2025-01-15, covering MCP group charters) places all three with the Working Group (WG) Leads acting autonomously:

| Decision Type | Authority Level |
| - | - |
| Meeting logistics & scheduling | WG Leads (autonomous) |
| Proposal prioritization within WG | WG Leads (autonomous) |
| SEP triage & closure (in scope) | WG Leads (autonomous, with documented rationale) |

If his charter follows that example, Kenji can act without a poll, but he must write down his rationale for closing the SEP. The table is an example; each Working Group defines its own authority in its charter.